Moving Claude beyond back-office work and into growing a business is how Anthropic described the new workflows in an update for small business owners. That update brought the workflow count to 43. It also added 27 integrations with software that such businesses already rely on, including Stripe, Square, Gusto, Xero, Zapier, Zoom, Atlassian, TikTok, Salesforce and Shopify. The product that received these additions is Claude for Small Business.